**Q: Does the Zoom plugin for Claude have a ready-made example for watching connection quality in a Windows meeting app?**

Yes. The plugin, found at `partner-built/zoom-plugin` in the anthropics/knowledge-work-plugins repository, has a Windows Meeting SDK service-quality guide with a complete C++ example class called `QualityMonitor`. It inherits from `IMeetingServiceEvent`, receives an `IMeetingService*` through its constructor, and keeps that pointer in the private member `m_meetingService`:

```cpp
class QualityMonitor : public IMeetingServiceEvent {
public:
    QualityMonitor(IMeetingService* meetingService) 
        : m_meetingService(meetingService) {}
```

One job is left to you. Of the interface's methods, the example writes out only `onUserNetworkStatusChanged`, and it closes with a comment saying to implement the other required `IMeetingServiceEvent` methods.